# Questions and answers: Slack and Project usage in Claude API analytics

These answers concern `GET /v1/organizations/analytics/usage`, a beta Claude API endpoint for token usage. It takes an Admin API key or a `read:analytics` key and is not available to organizations with HIPAA readiness enabled.

**Can I see what one person used through Claude Tag (Claude in Slack)?**
Yes, with `claude_tag_user_ids[]`. Supply the Slack user ID, such as `U0123ABCDEF`, not the claude.ai user ID. Usage that is not Claude Tag, and Claude Tag usage not attributed to a single user, never matches.

**How is Claude Tag spend categorized?**
`claude_tag_categories[]` accepts `dm`, `engaged`, `monitoring`, `proactive` and `scheduled`. Uncategorized usage never matches the filter.

**Why does my Project filter omit chats outside Projects?**
`claude_project_ids[]` matches claude.ai Project IDs exactly, for example `claude_proj_...` or `chan_...`, and usage outside a Project never matches.

**Which value appears when I group by `tags.claude_apps[<key>]`?**
For usage without a `claude_project_id`, the row shows the value from the chat or session. For usage in a Project, it shows the Project's value, which is null when the Project has none for the key. A value placed on a chat or session while it is in that Project may or may not count. A parent organization's API key, or an organization that can't use these tags, gets a 400.

**Does that tag affect the allowed date range?**
It does. One such key is treated as grouping by Project for date-range limits. Combined with `claude_project_id`, it requires daily buckets or no buckets. Combined with a Project tag (`tags.claude_project[<key>]`) or another `tags.claude_apps[<key>]` key, it counts as a further dimension for those limits, but not toward the 5-dimension cap.